To save a round trip, a developer at a catering company bundles the manager's approval of a consent prompt with her next chat message in one call. The call fails with a 400 error.

The approval is a `user.mcp_elicitation_response` event, which answers an `agent.mcp_elicitation` event in a Managed Agents session on Amazon Bedrock (beta). A Send Events request (`POST /anthropic/v1/sessions/{session_id}/events`) that holds this event can also hold only other `user.mcp_elicitation_response` events and `user.interrupt` events. Any other type, including `user.message`, causes a 400 error, so the chat message belongs in a separate request. A request with this event also fails with a 400 error if the service does not support MCP elicitation.

Order matters when an interrupt is included. Events apply in the order sent, so an `accept` followed by a `user.interrupt` that reaches the thread makes no tool call.